Claude Enterprise customers have access to the capabilities behind Claude's investment memo workflow, in which Claude pulls data from financial platforms, analyzes it, and produces a Word memo for an investment committee. A second condition applies to the data itself. The financial data connectors, which link Claude to providers such as Daloopa and S&P Global, may require existing subscriptions or licenses with those underlying providers.